Dmitri administers Claude Code for a game studio and keeps a log of tool activity through a centrally managed hook that fires after each tool call. He notices that calls refused before execution have vanished from the log.

This is a deliberate change. Claude Code 2.1.328 (November 19, 2026) changed managed `PostToolUse` hooks to no longer fire for calls refused before they ran. For those calls, the hook produces no log entry, and it can't rewrite, block or stop anything there.

The closest substitute is a `PostToolBatch` hook, with two limits that Dmitri should plan around. It gets most of those refused calls, not all of them. It also receives them without any mark saying that they were refused. A log built on `PostToolBatch` therefore won't be a complete or labelled record of refusals.